Priya, a product marketer, joined her company's Claude Team plan last week. She had already been using Claude on her own with the same work email, and now she can't find a brainstorming chat from last month. She wonders whether joining wiped it.

The likely explanation is that she has two accounts. One email address can hold both a personal Claude account (the one she signed up for herself) and an organization account (the one that comes with a Team or Enterprise plan). Each keeps its own separate chats and projects, so a chat from the personal side doesn't appear in the organization side.

To reach it, Priya clicks her initials or name in the lower left corner and selects the other account. Unless an Enterprise admin has claimed the personal account, she can keep both and nothing changes.